Anthropic cannot verify that a developer's plugin tools will work as intended or stay unchanged, and the choice of which tools to offer is outside its control. For these reasons, users are advised to rely only on plugins whose developers they trust. That advice is printed below the tool list on the Claude marketplace page for Mercury, the plugin that links a Mercury account to Claude.